**Is chunking worth it when one Claude call would do?**

A developer whose sublease agreement fits in Claude's context window can summarize it in one pass, and nothing forces a split. There is still a reason to consider one: a summary assembled from per-chunk summaries often includes important details that the one-pass version lacked. Two situations remove the choice, namely text longer than the context window and several related documents that need a joint summary. The chunk-and-combine approach used in all of these cases is called meta-summarization.